One critical CVE (Common Vulnerability and Exposure) with a working exploit, arriving on a Monday, is the scenario that the standard tabletop exercise assumes. Anthropic argues that planning around a single event like this might be unwise now that AI capabilities have improved. To stress-test their responses properly, security teams should rehearse a week in which five incidents land. "Preparing your security program for AI-accelerated offense" lists this as "Run a tabletop for five simultaneous incidents."